**The Autodesk Fusion plugin for Claude: what it does**

The Claude marketplace lists an Autodesk Fusion plugin with the one-line description "Create, modify, and inspect CAD geometry in Fusion." The component that does this work is the Fusion MCP server, a program that links Claude to a live Autodesk Fusion session. Through that link, Claude sends tool requests and carries out real-time modeling and command-based operations directly inside Fusion.

Three of the features named in the listing describe how this link behaves in use.

*Real-time interaction.* Commands go to a Fusion session that is already active. Their results show up immediately in the user's design workspace, so the person working with Claude sees each change in Fusion as it is made.

*Session-based modeling.* The user works through natural language prompts. With those prompts, the user can create, modify, and inspect three kinds of content in Fusion: 3D geometry, sketches, and features.

*Live command execution.* The server runs Fusion operations on request. The listing gives creating primitives, applying modifications, and querying design data as examples, and the user can do all of these without leaving Claude.

The three features cover different parts of one exchange. Session-based modeling concerns the input, which is a prompt in ordinary language. Live command execution concerns the action, which is a Fusion operation started from Claude. Real-time interaction concerns the outcome, which appears at once in the open workspace. The operations also run in two directions: creating and modifying change the design, while inspecting and querying design data read information from it.